Code that parses extension-related setting changes from the Claude Compliance API has to handle two value shapes. A change to the desktop extension allowlist setting comes as booleans, under the type `is_desktop_extension_allowlist_enabled`. A change to the browser extension setting comes as maps, under the type `browser_extension_settings`. Null is possible in both cases. These entries sit in the `updates` array of `ClaudeOrganizationSettingsUpdated` activities listed by `GET /v1/compliance/activities`; the boolean kind looks like this:

```json
{
  "type": "is_desktop_extension_allowlist_enabled",
  "current_value": true,
  "previous_value": false
}
```